A black or placeholder tile left on screen after the local camera goes off is the documented result in the Zoom Video SDK for Web when the video is still attached. Cleaning it up means detaching the local user's video with `stream.detachVideo()`, using the `userId` returned by `client.getCurrentUserInfo()`. The call that switches the camera off and stops capture in the first place is `await stream.stopVideo()`, according to the Zoom plugin for Claude's video-rendering guide.

```javascript
// Stop capturing video (turns off camera)
await stream.stopVideo();

// Detach to clean up
const currentUser = client.getCurrentUserInfo();
await stream.detachVideo(currentUser.userId);
```